Tracing one ancestor means searching census, parish and ship records, and a genealogy service wants Claude to request those searches together. The team likes Managed Agents but hosts everything on Amazon Bedrock.

Requesting several tools in one response is parallel tool use, and its availability depends on both the API and the platform. Through Managed Agents it is in beta for all models and always on. It is listed on three platforms: the Claude API, Claude Platform on AWS, and Claude Models on Google Cloud (Anthropic managed).

For Amazon Bedrock, Amazon Bedrock (bedrock-runtime), Claude Models on Google Cloud (Google managed) and Microsoft Foundry, the availability listing covers the Messages API alone, with status Available for all models. The genealogy team can stay on Bedrock and use the Messages API, or choose one of the three platforms above and accept beta status with Managed Agents.